**`connection closed before the tool call was answered`**

`connection closed before the tool call was answered` is an error that an MCP tool call in Claude Code can fail with when the connection closed while the call was pending and Claude Code didn't repeat it. Claude Code can repeat such a call once, on a new connection, for an HTTP server or a claude.ai connector. Authors of MCP servers make that possible by marking tools that are safe to call twice, using the `idempotentHint` or `readOnlyHint` annotation in `tools/list`.